`/model` changes the model in Claude Code, and it runs as soon as you send it, even if Claude is in the middle of a turn; it isn't queued. The switch reaches the turn already underway: Claude Code uses the new model starting with the next request it makes in that turn. One step can come first. If Claude Code shows a cache warning, the new model is used once you confirm it.